# The defensive review in the dpa-review skill

The privacy-legal plugin in Anthropic's claude-for-legal repository includes a skill called dpa-review, which checks a Data Processing Agreement (DPA) against a legal team's own playbook. When the user's company is the processor and a customer has sent its DPA, the skill directs Claude to run a defensive review. Its premise is that customer DPAs try to push operational burden onto the processor.

The method is the same for each clause. Claude is to compare what the customer asks for with the playbook. Where the request lies outside it, Claude is to push back to the team's standard position, which is recorded in the config CLAUDE.md, and be ready to fall back to the acceptable position.

Several of the risky clauses would constrain how the processor runs its systems. A subprocessor approval right, or veto, would leave the company unable to add infrastructure without approval from each customer. On-site audits on short notice are judged unworkable at scale. In both cases the instruction is to apply the playbook position. Hard data residency, which confines data to a single country or data center, may not match the company's architecture. Here the skill asks for the playbook position on data location and a confirmation of what the company can actually commit to.

Two further clauses concern control and exposure. A customer's right to issue binding "instructions" amounts, in the skill's view, to open-ended operational control, so Claude is told to define instructions as "documented in the Agreement or agreed in writing". Uncapped processor liability is labeled "bet-the-company", and the answer to it is the playbook position on liability for data.